**`client.Beta.Sessions.New` with a file resource and async tools (Go SDK, beta)**

`client.Beta.Sessions.New` starts a Claude Managed Agents session from an `anthropic.BetaSessionNewParams`. `Agent` references an agent that already exists, `EnvironmentID` names the environment, `Resources` mounts the uploaded file, and the empty struct in `AsyncTools.OfEnabled` turns async tools on.

```go
session, err := client.Beta.Sessions.New(ctx, anthropic.BetaSessionNewParams{
    Agent: anthropic.BetaSessionNewParamsAgentUnion{
        OfString: anthropic.String(agent.ID),
    },
    EnvironmentID: environment.ID,
    AsyncTools: anthropic.BetaManagedAgentsSessionAsyncToolsParamsUnion{
        OfEnabled: &anthropic.BetaManagedAgentsSessionAsyncToolsEnabledParams{},
    },
    Resources: []anthropic.BetaSessionNewParamsResourceUnion{{
        OfFile: &anthropic.BetaManagedAgentsFileResourceParams{
            FileID:    file.ID,
            MountPath: anthropic.String("/data.csv"),
        },
    }},
})
```